# Questions about Managed Agents sessions and Terraform

**My agent and environment are in Terraform. Which resource type creates a session?**

None does. In the Anthropic Terraform provider (`anthropics/anthropic`), sessions are not resources. The configuration exposes the values that a session request uses as Terraform outputs, and your code passes them to the SDK's method for creating a session.

**Which values have to be outputs?**

Two are required by every session: the agent's `id` and the `environment_id`.

**Which ones are optional?**

A session may additionally name:

- the agent's `version`
- the `vault_ids`
- memory stores to mount, given as `resources`

Output whichever of these your sessions use, in the same way as the required pair.

**Do I have to assemble the request body myself?**

There is a model to copy. The `anthropics/terraform-provider-anthropic` repository on GitHub has an example called `managed-agents/coding-agent`, which puts the entire request body into one output named `session_request`. After applying that example, print the body with:

```bash
terraform output -raw session_request
```

What this prints is ready to hand to the SDK's method for creating a session.

**Does `session_request` exist in every configuration?**

It is an output that the `managed-agents/coding-agent` example defines. In a configuration of your own, you declare the outputs for the values your sessions need.

**I want a session to begin every night. Should a timer run that command?**

For sessions that start on a schedule, use a scheduled deployment instead. Outputs cover the case where your own code starts the session through the SDK.